`Join()` on the Zoom Windows Meeting SDK's `IMeetingService` can return `SDKERR_SUCCESS` before the app is actually in the meeting. The app is in only when the `onMeetingStatusChanged(MeetingStatus status, int iResult)` callback reports `MEETING_STATUS_INMEETING`. The authentication guide in the Zoom plugin for Claude (`anthropics/knowledge-work-plugins`) reflects this in the message its example prints right after a successful call:

```cpp
err = g_meetingService->Join(joinParam);
// after err == SDKERR_SUCCESS:
std::cout << "Join() called, waiting for MEETING_STATUS_INMEETING..." << std::endl;
```